The `diligence-grid` cookbook in anthropics/claude-for-legal ships CSVs only. Producing xlsx from the headless agent would require a trusted runtime and a macro surface that the cookbook deliberately does not assume. The deploying team converts the CSVs to `.xlsx` using Claude in Excel, openpyxl, or Google Sheets via the Sheets API, following `corporate-legal/skills/tabular-review/references/excel-output.md`. That structure has hidden `_source` columns, cell comments showing the quote on hover, state-based fills, a `Verified` dropdown per column, and `_schema` and `_summary` sheets.